**Self-test: the backup stage of a Kubernetes upgrade of self-hosted Claude Managed Agents**

An operator upgrading to release 0.20.0 has the public backup key `cma-backup.agepub` in the current directory and is about to run:

```bash
set -o pipefail
PGSSLMODE=require pg_dump -d '<connection-string>' -Fc \
 | age -r "$(cat cma-backup.agepub)" -o cma_server-<old-version>.dump.age
```

1. The server values file sets both `migrate.database.url` and `database.url`. Which one fills `<connection-string>`?
2. The chosen URL contains a password and a certificate path. What needs editing?
3. A rehearsal left a file with the intended output name. What happens to it?
4. `pg_dump` prints an error, yet a `.dump.age` file exists. Can the upgrade continue?
5. A year ago the team rotated the encryption key, suspecting a leak. Does that add a step?
6. Later, the new release fails to start. Is rolling back the first move?

**Answers**

1. Use `migrate.database.url`. The `database.url` value applies only when the migration URL isn't set.
2. Remove the password, because the command asks for it at a prompt. Change the certificate path to a copy on the machine that runs the backup.
3. The `age` encryption tool overwrites it, so pick a name that no file has.
4. No. Any error makes the backup unusable. Resolve the cause and repeat the backup first. A backup test can then confirm that the file loads.
5. Yes. Replace the signing key once the backup is done and before starting the new release.
6. No. Troubleshoot the upgrade first, which is also the response when a test session's agent can't run a command. Roll back only if the cause can't be fixed. The migration can't be undone, so a rollback might mean restoring this backup and losing everything written after it.